A freelancer maintains a dozen small client projects, among them a dental office's appointment-reminder writer built on Claude Haiku 4.5. She tracks which models might disappear by skimming social media and keeping guesses in a calendar. The dentist has asked how long the tool can run unchanged.

The Model deprecations page of the Claude Platform documentation replaces the guesswork. It gives the lifecycle status and retirement commitments for every Claude model, so one page covers all twelve projects:

https://platform.claude.com/docs/en/about-claude/model-deprecations

Claude Haiku 4.5 has the status Active (legacy), and its retirement will come not sooner than October 15, 2026. That date is the earliest possible point, not a scheduled shutdown day. She can tell the dentist the model is still available, and that Anthropic recommends considering Claude Haiku 5.5, for which a migration guide from Claude Haiku 4.5 exists.